Network administrator Amara receives a ticket: engineering wants Claude Code cloud tasks to run on internal hosts, and she must write the firewall rules. Her first draft reserves an inbound port for Anthropic.

She can delete that rule. In a Claude Code self-hosted environment, which executes cloud sessions on infrastructure the organization operates, Anthropic never connects into the network. Every connection is outbound.

Traffic to Anthropic is outbound HTTPS to `api.anthropic.com`. It covers queue polling by the runner (the program that claims and executes sessions), the session's event stream, and, by default, model inference. Sessions can also reach a short list of further hosts, given in the feature's network requirements, which Amara should check as well. Sessions reach internal services from inside the network, and an internal git host the same way. Self-hosted environments are in public beta on Team and Enterprise plans.